The 200K context window available in every Claude 3 model was to be put to use in making the code suggestions of the AI coding assistant Cody more accurate and relevant. The plan was to bring additional sources of context, such as system monitoring metrics, into an integrated development environment. Anthropic's case study described this as an experimental project already launched by Cody's maker, Sourcegraph.